While writing error handling for a meeting-notes assistant, a developer wants a branch for one Claude API failure: the 400 raised when content before a thinking block has changed. She follows the habit of branching on types and codes, never on text, and finds nothing to key on.

This prefix check error is the exception to that advice. Every 400 error has the type `invalid_request_error`, so the type can't single it out, and this error carries no `error.details.error_code`. Her code has to recognize it by the `message` field.

The match should cover only this phrase:

```text
The block is bound to a different conversation
```

The rest of the message can change, including the sentence that names what differs, such as `system` or `tools`. Comparing against the whole message could stop working when that wording changes.